A cost spreadsheet for Claude Haiku 5.5 goes wrong if it leaves cached tokens out when choosing the price tier. With 80,000 tokens read from cache and 30,000 written to it, a request already exceeds 100,000 tokens, so the higher tier applies: cache hits cost $0.05 rather than $0.01 per million tokens. On models priced by prompt length, cache reads and writes count toward that length. The same sheet should apply the prompt caching multipliers together with any Batch API discount, long context pricing or data residency modifier.